**Can I just port a Python example to C# for the Claude API?**

*I've written plenty of both languages. I found an Anthropic Python SDK sample that does what I want, so my plan is to translate it line by line into C#. Any reason not to?*

Start from the C# repository instead. `https://github.com/anthropics/anthropic-sdk-csharp` has its own runnable programs under `examples/`, and those give the exact C# syntax, which a translation would leave you guessing at. The Anthropic SDKs spell the same resource differently. The beta managed-agents namespace for agents, for example, is `client.beta.agents` in Python, `client.beta().agents()` in Java, `client.Beta.Agents` in Go and `$client->beta->agents` in PHP. Whichever language you target, use the `examples/` programs in that language's own Anthropic SDK repository.